**Q: I'm filling in the FDA protocol template from Anthropic's clinical-trial-protocol skill. My overview of adverse events goes right under the 8.3 heading, correct?**

No, that heading stays empty. In FDA-Clinical-Protocol-Template.md, which the clinical-trial-protocol skill in the anthropics/healthcare GitHub repository includes, Section 8.3, "Adverse Events and Serious Adverse Events", carries the instruction "No text is to be entered in this section; rather it should be included under the relevant subheadings below." Your content belongs in the subsections, such as 8.3.1 Definition of Adverse Events (AE) and 8.3.2 Definition of Serious Adverse Events (SAE). Each of those two offers example text in square brackets and an `<Insert text>` placeholder.